**Questions and answers: the Claude Enterprise security center and Microsoft 365**

**What is the security center in Claude Enterprise?**
It is a place where Claude Enterprise admins review security controls. According to Anthropic's Claude changelog, "It compares your organization's Claude settings with Anthropic's recommended configuration."

**What are an organization's settings measured against?**
The point of comparison is Anthropic's recommended configuration. The organization's own Claude settings are one side of the comparison, and Anthropic's recommendation is the other.

**When did Anthropic announce that it covers Claude for Microsoft 365?**
The changelog entry is dated December 16, 2026. It states that the security center now shows the security controls for Claude for Microsoft 365.

**Which Office apps are included?**
Four apps are named: Excel, Word, PowerPoint, and Outlook.

**Are the Microsoft 365 controls reviewed apart from other Claude settings?**
Anthropic describes them as available for review alongside the organization's other Claude settings, within the security center.

**Where does an admin go to see them?**
The navigation path is Organization settings > Security posture. The security center is the name of the feature, and Security posture is the label to look for under Organization settings.

**Which account type does the update apply to?**
The changelog lists the product as Claude and the account type as Enterprise, and it names Claude Enterprise admins as the people who can review the controls.